**Event history** in CloudTrail leaves out object reads, writes, and deletes for an Amazon S3 bucket that serves as customer-owned storage under Enterprise Frontier Safeguards (beta). Those operations are Amazon S3 data events. CloudTrail records them only after you turn on data event logging for the bucket, and AWS bills you for that logging.